**Cookbook guide: classifier fallback for Claude Fable 5**

The Claude cookbook includes a guide named "Classifier fallback and billing for Claude Fable 5." It demonstrates two linked tasks. The first is detecting a refused request, meaning a request that the model declined. The second is falling back, which means having another model take that request. The guide treats fallback both on the server and in the SDK, and it is listed together with Claude Platform's refusals and fallback examples.